**Q: Confused about who actually executes a "custom" tool in Claude Managed Agents. Does Anthropic run my function for me?**

No. In Claude Managed Agents (beta), a custom tool is one that your own code runs. When the agent wants to use it, the agent emits an `agent.custom_tool_use` event and then waits. Your code does the work and sends back a matching `user.custom_tool_result` event, which is the answer the agent is waiting for.

If you use a self-hosted sandbox, you don't need a separate service for this. The worker you run for that sandbox can be the code that serves the custom tool: it runs the implementation and posts the result event.